**Does an invitee keep access after the inviter leaves?**

When a colleague leaves your organization, or no longer has edit access to a Claude artifact, the people who accepted that colleague's invitations can still open it, and this continues until somebody removes them. Anyone who hadn't accepted yet holds an invitation that no longer works. All invited people lose access together if the artifact is deleted. This is how Claude's email invitations behave; the feature is in beta for Pro, Max, Ultra, Team, and Enterprise plans.